Clear names, documentation where the logic is non-obvious, test coverage, duplication and single responsibility are the five things Anthropic's Engineering plugin weighs when it considers how maintainable a code change is. They appear under the Maintainability heading of the plugin's code-review skill, whose definition is `engineering/skills/code-review/SKILL.md` in the GitHub repository anthropics/knowledge-work-plugins.